**Someone told me Claude helped with Anthropic's own terms of service. That sounds like a joke. Is it true?**

It is true, in a limited sense. For the Consumer Terms of Service update effective April 15, 2024, Anthropic said it reorganized and simplified its Terms of Service "with some help from Claude." The goal was to make the terms easier to understand. Anthropic listed this under the heading "Enhanced clarity," one of four key changes in that update. The other three concerned the definition of "Providers," software updates, and open source software. The wording credits Claude with some assistance, and it presents Anthropic as the party that did the reorganizing and simplifying.